**How should I prepare PDF files before sending them to Claude?**

*My inputs are a mess: sideways pages, decorative typefaces, faint print, and a few enormous files. What's worth fixing?*

All four problems are worth addressing. For optimal results with PDF support in the Claude API, use standard fonts, make sure the text is clear and legible, rotate pages to their proper upright orientation, and split large PDFs into chunks when needed.

Splitting is especially relevant for dense files. A PDF with many small-font pages, complex tables or heavy graphics can fill the context window before it reaches the page limit, and requests with large PDFs can fail below that limit even when the file comes through the Files API.